**Letting a teammate update the same agent you created**

For a second person, or a CI job, to modify an existing Managed Agents resource from its file, their checkout needs to know which ID that file maps to. Without the mapping, the Anthropic CLI has no record to match against and the result is a duplicate. The mapping lives in a lock file that `ant apply` generates on its first run, placed in the current working directory (run from the repo root). Its name is `claude-lock.json`, and it should go into version control.